For convenience, a freelance photographer's nephew wants to attach a venue-scouting agent to her everyday browser, where her email, bank, and client galleries are all logged in. So far it has run only in a throwaway browser.

Two steps come before a driver for Claude Platform's SDK toolsets (beta, Python and TypeScript) runs against any browser that isn't a throwaway one. The driver is the code that operates the browser on Claude's behalf.

The first step is writing a URL policy, a check that the SDK runs for `navigate`. Without a policy, the SDK checks no URL. The second is choosing a browser profile that isn't signed in to any account whose data or actions she wouldn't hand to Claude. Her daily profile fails that test, so the agent needs a separate one. For a browser that a provider hosts, the guidance on remote and hosted browsers applies too.